# Choosing the Skill set for a Claude API request

An Agent Skill is a folder of instructions, scripts and resources that extends what Claude can do. A Messages API request names its Skills in the `container` parameter and enables the code execution tool. Three considerations decide what belongs in the list.

**The shape of the task.** Several Skills belong together when the work crosses document types or domains. Typical pairings are Excel data analysis with PowerPoint slide creation, a Word report with export to PDF, and custom domain logic with document generation. A Skill that the task will not use should be left out, since unused Skills affect performance.

**What the container allows.** All Skills execute inside the code execution container, and adding more of them does not loosen its limits. It has no network access, so no Skill can call an external API. Packages cannot be installed at runtime, which restricts scripts to the pre-installed ones. The environment is also isolated: a request receives a fresh container unless it specifies the ID of an existing one.

**The prompt cache.** For applications that use prompt caching, the Skill list is part of the cacheable prefix, because Skills are rendered into the system prompt in a fixed order. Repeating an identical list gives a cache hit. Sending `[xlsx]` in one request and `[xlsx, pptx]` in the next alters the prefix and gives a miss. Caching works best when the list, order included, stays the same across requests.

This Python `container` value suits a job that analyzes a spreadsheet and then builds slides:

```python
container = {
    "skills": [
        {"type": "anthropic", "skill_id": "xlsx", "version": "latest"},
        {"type": "anthropic", "skill_id": "pptx", "version": "latest"},
    ]
}
```